**Long Claude API chats show far more dropped-thinking entries than short ones. Does that mean my harness edits long chats more often?**

Not necessarily. With `drop_block`, the API removes a thinking block that fails the preserved-thinking check (on models such as Claude Fable 5.1 and Claude Haiku 5.5) and lists it in the response's `input_transformations`. The block stays invalid, so each later request that replays it produces another entry. A long conversation simply has more later requests, and a per-request tally grows with them even when only one edit happened. Count *new* dropped blocks per conversation instead: a block counts the first time it is dropped and is ignored on repeat appearances. Compare long and short chats on that number.